A List Sessions request on Google Cloud (Anthropic managed) authenticates with a Google Cloud access token sent as a bearer token. List Sessions is the beta Claude API endpoint `GET /v1/sessions`, which returns Managed Agents sessions. In curl, the `Authorization` header is built with shell command substitution, so the output of the `gcloud` command becomes the token:

```bash
-H "Authorization: Bearer $(gcloud auth application-default print-access-token)"
```